# A conversation before shipping: steering a cached Claude API chat

Two engineers maintain a tutoring app on the Claude API. They want to change the assistant's instructions after a student finishes a lesson.

**Ines:** The new instructions arrive halfway through the chat. Is there a feature for that?

**Tomas:** Mid-conversation system messages. We append a system message at that point, provided our model is one that accepts it. There is also a turn-scoped kind, and that one has its own beta header.

**Ines:** We mark the lesson material with `cache_control` for the pricing benefit of prompt caching. Does the appended message disturb that?

**Tomas:** I won't guess. The Mid-conversation System Messages page on platform.claude.com describes the effect on the prompt cache, and the Prompt Caching page lists what invalidates it. We should read both.

**Ines:** Suppose we ship and see misses anyway.

**Tomas:** Then we use cache diagnostics, the Claude Platform feature for finding out why a request missed the prompt cache. I'd also review the cache durations, the timing of concurrent requests when a whole class starts together, and, if we add pre-warming, what it rejects.

**Ines:** One more idea. The review questions are easier than the lesson. Could we spend less on them?

**Tomas:** That's the effort parameter. Its levels trade cost against quality, and there are two ways to change it mid-conversation. Effort interacts with thinking, so we'd evaluate answers at the new level before committing.

**Ines:** So the list is model support for the system message, its cache effect, cache diagnostics for any misses, and a choice between the two ways of changing effort.